An administrator who doesn't want Quick Entry, Claude Desktop's message box that opens over other apps on Mac, to offer files or screenshots from those apps can switch off two Claude for Government settings: **Sharing files open in other apps** and **Screenshots of the screen and other apps**. This works on Claude Desktop 3.6556.1 or later. To stop the app from holding computers awake, on 2.7032.0 or later, the setting to switch off is **Keep awake**. All three arrived in release 2026.12.04.1, start out on, and sit under **Config > Product availability**.